One setting covers all linked organizations when several Claude Enterprise organizations sit under a parent: once the parent organization's Primary Owner enables the Compliance API, it is on for each of them. This is the API for programmatically retrieving Claude chat data, file content, and activity feed events. Parents enrolled in Centralized Management follow another route, in which a parent Owner switches it on at admin.claude.com > API keys.